# Worked example: "roll up all our USDC" in TRES Finance

Suppose a user of the TRES Finance plugin for Claude Code asks to "roll up all our USDC". USDC is an asset class, which can span many asset keys, but a rollup rule (a rule that consolidates repetitive sub-transactions into one entry per interval) targets a single asset key. The tres-rollup-rules skill calls the way across this gap the asset-class bridge.

Claude may begin by grouping on `asset__asset_class__symbol` to set priorities. The skill then requires each promising class to be expanded into its concrete keys, which the main discovery query returns:

```graphql
query GroupByKey($ts_Gte: DateTime, $ts_Lte: DateTime) {
  subTransaction(
    timestamp_Gte: $ts_Gte, timestamp_Lte: $ts_Lte,
    excludeRollups: true,
    groupBy: ["belongs_to", "asset", "platform", "balance_factor"],
    aggregations: [
      { field: id, function: COUNT, alias: "count" },
      { field: fiatValue, function: AVG, alias: "avgFiat" }
    ]
  ) {
    groupedAggregations { groupKey results { alias value } }
  }
}
```

Every `groupKey` carries a wallet id, an asset key, a platform and a balanceFactor. The wallet id becomes `internalAccountId` and the key becomes `assetId`, so nothing is guessed from names or symbols.

Imagine one wallet shows outflows under three USDC keys, two with hundreds of sub-transactions and one with 20. Groups under about 50 are rarely worth a rule, so the two large groups are the stronger candidates, with one rule per (wallet, assetKey, platform, direction). The report surfaces the sibling keys on that wallet, which lets the user see the variants each rule does and does not cover.

To isolate one group afterward, Claude passes the wallet in `belongsTo_In: [ID]` (always an array), the key in `asset_In: [ID]`, and `-1` in `balanceFactor: Float` for OUTFLOW, where `1` would mean INFLOW. A class as a whole is filtered with `asset_AssetClass_In: [ID]`.